**Create the new CA (supplied MCP tunnel server certificate)**

"Create the new CA" is the second step when replacing the certificate authority (CA) of a server certificate that you supplied to a Claude Enterprise MCP tunnel. You work in your own certificate system and produce a self-signed root CA that meets all of the tunnel's CA certificate requirements. The CA is dedicated to the tunnel. Its certificate is saved under the name `ca.crt` and kept in a new directory.